Prompts, the natural-language instructions given to Claude during a conversation, have four recommended uses in Anthropic's "Skills explained" guide of March 5, 2026. One-off requests look like "Summarize this article." Conversational refinement looks like "Make that tone more professional." Immediate context looks like "Analyze this data and identify trends." Ad-hoc instructions look like "Format this as a bulleted list."